`group_by[]=inference_geo` splits Claude Platform's legacy usage report by data residency geo, which helps verify geographic routing across an organization. The first query fragment below groups by geo and model, and the second keeps one geo:

```text
group_by[]=inference_geo&group_by[]=model
inference_geos[]=us&group_by[]=model
```

The `inference_geos[]` filter takes `global`, `us` or `not_available`; the last targets models released before February 2026 (prior to Claude Opus 4.6 and Claude Sonnet 4.6). Both fragments work on `/v1/organizations/usage_report/messages` in the legacy Usage and Cost API for Claude Console organizations.